The help text for a chess-coaching site needs a sentence about who at Anthropic might look at a flagged exchange with Claude, and the developer's draft vaguely says "Anthropic employees."

Claude Platform's arrangement is narrower. Automated safety monitoring checks prompts and responses for misuse, and its findings are reviewed only by a small, specialized team of approved reviewers at Anthropic. This step is called Anthropic Human Review, and the team does it only while the setting is on for the workspace.

For the question of why someone would look, the developer can consult the Access Transparency reason codes, which describe the types of reasons for which Anthropic would access content. Access Transparency is the record of such views: each one produces an `anthropic_access` event, where Access Transparency covers the access.